**Setting up Zoom Video SDK to record into our own S3 bucket, and pasting in an access key looks easiest. Is there a safer way to give Zoom access?**

There is. The BYOS (Bring Your Own Storage) guide in the partner-built Zoom plugin of Anthropic's knowledge-work-plugins repository recommends Cross Account Access over AWS access keys when possible. With Cross Account Access, Zoom assumes an IAM role in your AWS account. The guide also says to set the External ID to your Zoom account ID, which prevents the confused deputy problem. The External ID goes in the condition of the role's trust relationship:

```json
"Condition": {
  "StringEquals": {
    "sts:ExternalId": "YOUR_ZOOM_ACCOUNT_ID"
  }
}
```

You can get the Zoom account ID from the help text below the ARN field in the Zoom portal.